**Where the session ID comes from when you build tools in Python**

The session ID for a claimed self-hosted work item in Claude Managed Agents (beta) is read from `work.data.id`. To get the standard tools for that session with the Python SDK, pass this ID along with your client and a working directory such as `/workspace`, under which skills are downloaded to `/workspace/skills/<name>/`. All three values go to the tool execution context, `AgentToolContext`, imported with the toolset function from `anthropic.lib.tools.agent_toolset`.

```python
async with AgentToolContext(
    workdir="/workspace", client=client, session_id=work.data.id
) as env:
    # skills downloaded to /workspace/skills/<name>/
    tools = beta_agent_toolset_20260401(env)
```